**Q: I keep a list of the API error codes my C# service handles. What did SDK 13.19.0 add that I should put on it?**

Version 13.19.0 of the Anthropic C# SDK (2026-12-09) brought six named errors. Three were tied to specific operations:

- `compliance_api_in_use`, for updates to compliance settings
- `baa_confirmation_required`, for creating and updating a workspace
- `inference_geo_required`, for messages

The other three were `linked_billing_required`, `media_download_failed` and `media_processing_failed`. Beyond those six, the release also added error codes for limits on JSON values and on document text, so leave room in your handling for limit errors of those two kinds.